**Grab's adoption of Claude, stage by stage**

Anthropic's customer case study on Grab, the Southeast Asian super-app, gives no calendar dates for this work, but its account of the Merchant AI Assistant can be read in five stages.

**1. The need.** Grab Product Manager Chris Collard traced the challenge to the company's rapid growth and extensive merchant network across Southeast Asia. He described the crucial need as "providing consistent, high-quality support to our merchant partners at scale."

**2. The evaluation.** Multiple AI models were tested for technical capability and real-world business impact. Grab followed how each performed on merchant engagement and retention and held interviews with merchant partners. Collard said Claude models, whose versions the study does not specify, performed best for Grab's requirements in evaluations centered on the GrabMerchant AI Assistant use case.

**3. The collaboration.** Work with Anthropic extended past technology licensing to architectural support and shared evaluation frameworks. Collard said Anthropic works alongside Grab's teams to solve business challenges and called it "a true strategic collaborator in our AI journey."

**4. The results.** The study reports that merchant issue resolution rate rose by 5.7 percentage points, inbound merchant conversations grew 8%, and negative merchant sentiment fell 25%.

**5. The plans.** Grab regards Claude as the long-term foundation of its merchant support ecosystem. When the study was written, the company planned to broaden what the Assistant can do and to streamline development through standardized infrastructure for multiple engineering teams. Grab was exploring MCPs for its backend infrastructure as a way to implement new features faster across teams.